A chain of veterinary clinics is porting its refill assistant from Ruby to Python. Today a nurse can block a refill before Claude's tool call executes, and the team assumes the same trick will survive the port.

It won't. Both versions use the Claude API's SDK tool runner (beta), which calls the API, executes tool functions and feeds results back. The Ruby code does a take-over: it inspects the yielded assistant message, then sends that message and a `tool_result` for every call itself. Whether this stops the function varies by SDK:

- Java and Ruby: it stops the function.
- TypeScript and PHP: only if a `tool_result` is pushed for every call.
- Python and C#: the function still runs.
- Go: no take-over exists.

For the Python port, gate inside the tool's function and return a "user declined" result, which works in every SDK, or write a manual loop, the recommended route for human approval.